Lucia owns a neighborhood bakery and has an announcement about holiday hours. It has to appear in several places where customers look, and she would rather not log in to each site one at a time.

The Zapier connector for Claude lists social media and ads among the jobs it does right away from chat. Through it, Claude can publish to Facebook Pages, Instagram, LinkedIn, Pinterest, and Google Business Profile. The same group of jobs also covers YouTube, Google Ads and Google Analytics. Lucia can write the announcement with Claude and ask for it to be published to her Facebook Page, Instagram and Google Business Profile. One of the listing's own sample requests has this form: "Post this update to our LinkedIn company page."